**Q: A teammate sent me a Claude skill he likes. He's a colleague, so can I skip checking it? If not, what am I looking for?**

Check it anyway. Install skills for Claude only from trusted sources, and review any skill from a less-trusted source before enabling it. That includes one shared by a colleague.

Start by reading the files bundled in the skill to understand what it does. Pay particular attention to:

- Code dependencies
- Bundled resources such as images or scripts
- Instructions or code that tell Claude to connect to potentially untrusted external network sources

The review matters because the main risks of skills are prompt injection, where Claude is manipulated into unintended actions, and data exfiltration.